**Code Review: Porting an Environment Lookup to AWS and Google Cloud**

The pull request moves a curl call to the Claude API's beta Get Environment endpoint onto two cloud platforms. The submitted Claude Platform on AWS version was:

```bash
curl https://aws-external-anthropic.$AWS_REGION.api.aws/v1/environments/$ENVIRONMENT_ID \
    -H 'anthropic-version: 2026-10-21' \
    -H 'anthropic-beta: managed-agents-2026-04-01' \
    -H "Authorization: Bearer $ANTHROPIC_API_KEY"
```

**Comment 1: authentication on AWS.** The host is correct, but the bearer header was carried over from the direct Anthropic API call. Claude Platform on AWS retrieves an environment with SigV4, AWS's request signing. Replace the last line with:

```bash
    --aws-sigv4 "aws:amz:$AWS_REGION:aws-external-anthropic" \
    --user "$AWS_ACCESS_KEY_ID:$AWS_SECRET_ACCESS_KEY" \
    -H "x-amz-security-token: $AWS_SESSION_TOKEN" \
    -H "anthropic-workspace-id: $ANTHROPIC_AWS_WORKSPACE_ID"
```

**Comment 2: the workspace header.** You asked whether `anthropic-workspace-id` is a real header for this endpoint. It is one of three optional headers that Get Environment lists: `anthropic-version` and `anthropic-workspace-id` are strings, and `anthropic-beta` is an array of AnthropicBeta values. Anthropic's AWS example sends all three, so please match it.

**Comment 3: Google Cloud (Anthropic managed).** Your plan was to reuse the workspace header there. Anthropic's Google Cloud example places the project and the workspace ID in the path instead, and it authenticates with an access token printed by `gcloud`:

```bash
curl https://claude.googleapis.com/v1/projects/$ANTHROPIC_GOOGLE_CLOUD_PROJECT/locations/global/workspaces/$ANTHROPIC_GOOGLE_CLOUD_WORKSPACE_ID/invoke/v1/environments/$ENVIRONMENT_ID \
    -H 'anthropic-version: 2026-10-21' \
    -H 'anthropic-beta: managed-agents-2026-04-01' \
    -H "Authorization: Bearer $(gcloud auth application-default print-access-token)"
```

Note the `locations/global` segment and the `/invoke` segment that precedes `/v1/environments/`. Changes requested on both calls.